`annotations` is a dictionary passed to `@mcp.tool`, the tool-registration decorator of FastMCP in the MCP Python SDK. In the example from the Python guide of Anthropic's mcp-builder skill, it holds a human-readable "title" and four boolean hints about the tool's behavior. The comments give the meaning of each value shown:

```python
annotations={
    "title": "Human-Readable Tool Title",
    "readOnlyHint": True,     # Tool does not modify environment
    "destructiveHint": False,  # Tool does not perform destructive operations
    "idempotentHint": True,    # Repeated calls have no additional effect
    "openWorldHint": False     # Tool does not interact with external entities
}
```